Reading a Zoom Phone user's profile and changing it are separate API endpoints, and each has three granular OAuth scopes to choose from. According to the Users table that the partner-built Zoom plugin keeps in Anthropic's knowledge-work-plugins repository, the first three scopes below apply to getting the profile and the last three to updating it:

```
phone:read:user
phone:read:user:admin
phone:read:user:master
phone:update:user
phone:update:user:admin
phone:update:user:master
```